A brewery's marketing coordinator, Stellan, wants a website mockup that uses the company's own typeface, icon set and product photos. He also has last year's label shots that he may need to remove once new ones arrive, so he asks whether the design plugin handles such files in both directions.

Subframe, a UI design plugin in the Claude marketplace, lists tools for these assets. The adding tools are `add_fonts`, `add_icons` and `add_images`, and the list also includes `create_asset_upload`. Each of the three asset types has a matching removal tool: `delete_fonts`, `delete_icons` and `delete_images`. Stellan's typeface corresponds to the font tools, his icon set to the icon tools, and his photos to `add_images`, with `delete_images` for the outdated shots. Using the plugin requires a Subframe account.